**Q: I run three cafés and mostly want to know how many people call us or ask for directions after finding us on Google. Is there anything in Windsor.ai for Organic Traffic for that?**

The `google-business-profile` skill in the Windsor.ai for Organic Traffic plugin for Claude is the part you want. Working with Google Business Profile through Windsor.ai, it covers location views, clicks, calls, direction requests and the search keywords tied to your locations. It also handles reviews and ratings, local posts and photos, and confirmed changes. Calls and direction requests, the two numbers you asked about, are both named in its description on the Claude marketplace.